**Last time I tried, our protobuf-only collector rejected everything Claude Desktop sent via the Claude apps gateway. I assume Desktop only speaks JSON?**

That was older gateway behavior. Before Claude Code v2.1.261 on the gateway server, the bootstrap response (the configuration Claude Desktop fetches from the gateway) set `http/json` regardless of your policy, so a collector accepting only protobuf rejected the exports. From v2.1.261, Claude Desktop uses `http/protobuf` unless the policy's `env` sets `OTEL_EXPORTER_OTLP_PROTOCOL`, or one of its per-signal variants, to `http/json`.

Claude Desktop uses a single encoding for all telemetry signals, so setting even one per-signal variant to `http/json` switches every signal to JSON. For your collector, upgrade the gateway server and make sure none of those variables is `http/json`.